Whether you halt one agent or all of them in a Claude Managed Agents (beta) multiagent session depends on a single field. Each agent works in its own session thread. To stop only one, send a `user.interrupt` event carrying that thread's ID. Without an ID, all non-archived threads are interrupted, and the primary thread is not spared. The ID goes in `session_thread_id`, which the Java SDK writes as `sessionThreadId`, the PHP SDK as `sessionThreadID`, and the C# and Go SDKs as `SessionThreadID`.